The values `"completed"`, `"warn"` and `"credential_exposure"` appear together in the example response for retrieving a Plugin version through the Claude API with `GET /v1/organizations/plugins/{plugin_id}/versions/{version}`. They fill the fields `status`, `assessment` and `reason`, in that order. The object that groups the three is named `content_scan`, and the endpoint is Get Plugin Version in the Plugins API, which is limited to Claude Enterprise organizations.